**Q: Am I right that the agent script in the long-horizon coding agent demo looks for its prompts relative to wherever it happens to be running, unless an environment variable says otherwise?**

A: Yes. As LEARNINGS.md in the archived repository anthropics/riv2025-long-horizon-coding-agent-demo describes it, `claude_code.py` picks the base location of the `prompts/<project_name>/` directory with this line:

```python
current_dir = os.environ.get('PROJECT_ROOT', os.getcwd())
```

If `PROJECT_ROOT` is set, that path is used. If it is absent, the current working directory takes its place. The detail to watch is what that directory is in a deployment: when `claude_code.py` is spawned as a subprocess, its working directory is the cloned target repo, for example `/app/workspace/agent-runtime`. Without `PROJECT_ROOT`, the script therefore searches for prompts inside that clone.